Olumide maintains the build scripts for a CMake project that uses the Zoom Meeting SDK. The program builds, yet the Zoom library files and the settings file are still sitting in their original folders instead of beside the executable.

The CMake template in the Meeting SDK Windows reference handles both copies. That reference belongs to the Zoom plugin, a partner-built Claude plugin in Anthropic's knowledge-work-plugins repository.

```cmake
add_custom_command(TARGET YourApp POST_BUILD
    COMMAND ${CMAKE_COMMAND} -E copy_directory
    "${CMAKE_SOURCE_DIR}/SDK/x64/bin"
    $<TARGET_FILE_DIR:YourApp>
)

configure_file(
    ${CMAKE_SOURCE_DIR}/config.json
    ${CMAKE_SOURCE_DIR}/bin/config.json
    COPYONLY
)
```

The first block is a `POST_BUILD` command that copies the SDK DLLs from `SDK/x64/bin` to the output directory of `YourApp`, the template's executable. The second places `config.json` in `bin` using `configure_file` with `COPYONLY`. The template also sets `CMAKE_RUNTIME_OUTPUT_DIRECTORY` to `${CMAKE_SOURCE_DIR}/bin`, the same folder that receives the config file.